# Questions and Answers: The Security Policy of anthropics/anthropic-cli

**What does this policy cover?**
It is the SECURITY.md file of the GitHub repository anthropics/anthropic-cli. That repository holds `ant`, the official command-line tool for the Claude Platform, which lets a user send messages, manage agents and sessions, upload files and script against the Claude API from a terminal.

**Where are the rules of Anthropic's bug bounty written?**
On HackerOne. The policy points readers to Anthropic's program page at hackerone.com/anthropic as the place where the Bug Bounty Program Guidelines are defined.

**Does HackerOne have any other role?**
Yes. According to the policy, Anthropic's security program is managed on HackerOne, and the reporting channel is there too. Anthropic asks anyone with a validated vulnerability in this functionality to send it through the HackerOne submission form that SECURITY.md links to.

**Who maintains the software?**
Anthropic does. The policy's wording is "This SDK is maintained by Anthropic," where SDK stands for software development kit.

**How does Anthropic describe its stance on security?**
The company writes that "The security of our systems and user data is Anthropic’s top priority." This is Anthropic's own statement about its priorities, made in the part of the policy on reporting security issues.

**What does the policy say to researchers?**
It opens by thanking readers for helping keep the SDKs, and the systems they interact with, secure. It also expresses Anthropic's appreciation for security researchers whose work of finding and reporting potential vulnerabilities is done in good faith.